Does it matter which account sends a rewritten conversation history? On four Claude models the answer is no, because each one verifies, for all accounts, that nothing before a resent `thinking` block has changed. Those models are Claude Sonnet 5.6, Claude Opus 5.6, Claude Mythos 5.2 and Claude Fable 5.2, and direct observation is still lacking for the two 5.6 models. This verification is called the prefix check, part of the Claude API's preserved thinking feature.